A backend engineer always knows what she wants to ask next. The gray proposed follow-ups that appear after Claude's replies distract her, both on her laptop and when she works on a remote build server.

These are prompt suggestions in the **Code** tab of Claude Desktop (Claude Code), and one switch disables them for local, SSH, and WSL sessions. She opens **Settings > Code** or **Settings > Claude Code** and turns off the **Prompt suggestions** toggle.

The change doesn't reach running sessions instantly. Each session stops showing suggestions the next time it starts, so she may still see gray text in a session she already has open. Each suggestion comes from a short background request that counts toward plan usage limits or API costs, which is another reason she might switch them off.